**`OTEL_LOG_TOOL_DETAILS=0` in the Claude Agent SDK**

`OTEL_LOG_TOOL_DETAILS=0` is a setting for Claude Agent SDK OpenTelemetry exports that goes a step further than leaving the variable unset. With the value `0`, third-party plugin and skill names are also hidden in the `plugin.name` and `skill.name` attributes. The same environment variable set to `1` works in the opposite direction, adding details such as tool input arguments. It can be placed in the process environment or in the per-call `env` option, like other telemetry variables.